`created_at`, `mime_type` and `size_bytes` are nullable fields of `GeneratedFileRetrieveResponse`, the Claude Compliance API's metadata object for a file the assistant created via tool use. `created_at` is the file creation timestamp in date-time format, `mime_type` is the MIME type of the stored file, and `size_bytes` is a number giving the stored file's size in bytes. Each is provided only when available.

```
created_at: string or null
mime_type: string or null
size_bytes: number or null
```